**Historical research as the basis for a cooperative campaign**

The Tahoe Lead Removal Project, a community group seeking the removal of old lead telecommunications cables from Lake Tahoe, grounded its campaign in the engineering history of those cables. Anthropic's case study of the group shows how its choice of tool, its reading of that history and its stance toward AT&T were linked.

The team selected Claude because it could handle large volumes of technical content and provide reliable analysis for communications with stakeholders. Organizer Evan Dreyer said he had tried other models and found their quality much lower, particularly for report creation; in his words, "It wasn't even close."

Dreyer said, "Claude enabled me to conduct almost all our research by analyzing Bell's historical papers on submarine telephone lines." Two Claude features supported the work. With Projects he uploaded multiple papers, then compared and crosschecked them to show how thinking at Bell Labs changed over time. With Artifacts he presented an objective analysis of that work on the group's website. The case study says the research foundation came together in weeks, whereas analyzing the Bell Systems documents and preparing permit applications would have required months of manual effort and been prohibitively expensive to hand to professionals.

This historical view was crucial to the group's collaborative approach. Its mission statement declined to blame AT&T, said the company was "not a villain," and credited the old Bell Labs Technical Journals with giving the team deep respect for the innovation the cables once represented. The group therefore framed removal as the completion of a technological transition begun decades earlier.